A self-employed bookkeeper has ten spare minutes and no one to handle IT. He keeps dismissing the reminders to install new versions of his software and asks which one change would protect him most.

For people without a security team, Anthropic's answer in "Preparing your security program for AI-accelerated offense" is to turn on automatic updates for the operating system, the browser and every application that offers them. Anthropic calls this the single most effective action available and notes that it requires no ongoing effort. The article also explains why speed matters: AI models excel at reversing a published patch into a working exploit, so the window between a patch appearing and an exploit becoming available is shrinking. The bookkeeper opens the settings of his operating system, browser and applications and switches the option on wherever it exists.